The portfolio-rebalance-review skill in Anthropic's Claude for Financial Advisors plugin covers the case where the analytics platform's security search fails outright, either by refusing the call or by returning an error in place of the resolutions. No position can then be keyed, so there is no portfolio to build. Claude is told not to ask for a save, not even as an offer that waits for the search to work, and to proceed as it would for a failed write. Step 6's close names the failed search as the reason the analytics are out.